`prefix_mismatch_behavior`, found at `thinking.block_binding.prefix_mismatch_behavior` under beta `thinking-binding-controls-2026-08-01`, governs thinking blocks that fail the Claude API's history-editing check. That check catches a system prompt, tool list or earlier message that changed after a thinking block was produced, and it covers Claude Sonnet 5.5 thinking blocks. If the field is unset, a failing Claude Sonnet 5.5 request might or might not get the 400. Claude Sonnet 5.5 accepts `block_binding` only with thinking on.